An investigator whose tool has fetched a Safety Case on Claude Platform still lacks the conversation text, because a message's prompt and response are never stored in a Safety Case or in a Safety Notice. Reading the flagged message calls for an access token. The listing and reading of the cases and notices themselves, through the beta Safety Cases API, is what the scope `read:compliance_review_cases` allows.